**When the job depends on something only your machines have**

Some agent jobs call an in-house binary or read data that Anthropic's cloud container does not contain. Others involve secrets that must stay on the developer's own systems, or tools that can run nowhere else. Claude Managed Agents, where Anthropic runs the agent loop, supports these jobs by letting tool execution move to a worker that the developer operates. That arrangement is a `self_hosted` environment. Jobs with none of these constraints belong in a `cloud` environment.